Avoiding circularity when modeling interest can be handled in two ways: base the calculation on the beginning debt balance, or iterate when circular references are enabled. That advice accompanies the standard formula, in which interest expense equals the average debt balance multiplied by the interest rate. The ending balance itself is beginning debt plus new borrowings minus repayments. Together these make up the debt schedule in `formulas.md`, the reference file of the 3-statement-model skill within Anthropic's model-builder agent plugin in the anthropics/financial-services repository.